An intern at a board-game publisher was given look-but-don't-touch access to count uploaded rulebooks. The developer who set it up is surprised when the intern downloads a full rulebook file with the same credentials.

This is expected on Claude Platform on AWS, where three `Get` actions in AWS IAM grant content download as well as metadata. `GetFile` authorizes `GET /v1/files/{id}/content`, `GetBatchInference` authorizes `GET /v1/messages/batches/{id}/results`, and `GetSkill` authorizes `GET /v1/skills/{id}/versions/{version}/content`. A principal with read-only access can therefore retrieve file bytes and batch results, not just list them.

For a counting task, the developer grants `aws-external-anthropic:ListFiles`, which maps to `GET /v1/files`, and leaves out `GetFile` and any `Get*` wildcard. `GetFile` cannot be split, since the one action covers both `GET /v1/files/{id}` and the content route.